**Skipping the YUV-to-RGB step when rendering Zoom video**

Avoiding RGB conversion altogether is possible for Zoom Video SDK raw frames on Linux if the toolkit accepts YUV directly. The Qt and GTK examples in the Zoom plugin's guide `raw-data-vs-canvas.md` both convert each YUV420 frame to RGB before drawing. One option in the same guide does not, and the guide states its advantage this way: "SDL2 supports YUV textures natively - no RGB conversion needed!"